# The zoom-mcp Preflight: Four Checks Before Using the Zoom MCP Server

Anthropic's knowledge-work-plugins GitHub repository includes a partner-built Zoom plugin for Claude. In its `partner-built/zoom-plugin/skills/zoom-mcp` directory sits a RUNBOOK titled "5-Minute Preflight", a diagnostic checklist meant to be run before using the Zoom MCP (Model Context Protocol) server. It asks four questions in order: is the token exported, does tool discovery work, does the token carry the correct OAuth scopes, and are AI Companion features enabled?

The first question concerns environment variables. Two shell commands show whether the tokens for the bundled connectors are present:

```bash
echo "${ZOOM_MCP_ACCESS_TOKEN:+set}"
echo "${ZOOM_DOCS_MCP_ACCESS_TOKEN:+set}"
```

A blank result means that the matching token still has to be exported, and the skill's `concepts/oauth-setup.md` guide explains how.

Tool discovery, the second question, is about whether the client can see what the server offers. For the Zoom MCP server, the runbook expects `recordings_list`, `search_meetings`, `get_meeting_assets` and `get_recording_resource` to be visible. Where the client exposes raw protocol inspection, a `tools/list` call should succeed as well.

The third question is about scopes, the permissions attached to the token. The kind of token matters too: user OAuth is the documented execution path for Zoom MCP content tools in this plugin, and the runbook warns against relying on Server-to-Server OAuth as a supported MCP auth model here.

The last question moves to Zoom's own settings. In the Zoom web portal, under Admin → Account Management → Account Settings → AI Companion, Smart Recording and Meeting Summary should be enabled by anyone who expects semantic search, meeting assets or transcript-rich recording content to be useful.